A researcher in a biology lab has inherited a sprawling analysis repository. He wants it checked for security flaws but has no idea how much to include or how deep to go.

Two things shape a scan by the Claude Security plugin for Claude Code. Scope is how much of the tree it looks at, and effort is how much work it does there. A user who knows can state them. Otherwise the plugin works them out with him.

It reads the repository before asking anything: how large the tree is, which directories hold real code, what branch he is on, and whether there is a diff to scan. The choices it offers are therefore concrete, with each option's cost stated. Every question carries an "I don't know" answer that resolves to a sensible default. The plugin says what it settled on before work starts.